# Questions from a new maintainer of an MCP extension repository

The answers below come from SEP-2133 (Final, created 2025-01-21), which defined extensions, optional additions to the Model Context Protocol (MCP) specification. It documents the design at acceptance, and the current specification takes precedence on requirements.

**Why does this extension live in a repository with others instead of standing alone?**
SEP-2133 chose extension repositories over individual, independent extensions. A repository groups related work naturally and supplies a governance structure, and as a maintainer you are in a position to enforce structure and conformity across the extensions it holds.

**Do I have to wait for the core maintainers before publishing a new version?**
No. Review of official extensions is delegated, and a new version of an extension MAY be published without core maintainer review. That review often takes months, and delegation lets extensions move autonomously instead of queuing behind it.

**A contributor tested the extension only against its previous version. Is that enough compatibility work?**
It covers half of the requirement. The design of an extension MUST consider and account for backwards compatibility across versions of the extension and also across versions of the core protocol.

**How much security work does an optional feature need?**
Being optional does not lower the bar. An extension MUST implement all security best practices related to the area it extends. An extension dealing with authentication, for example, has to implement the best practices that apply to authentication.